Code is the easy part of upgrading Ewan's genealogy research assistant. What worries him is the English: one instruction caps family summaries at a paragraph, another says when to search census records, a third hands branches of a tree to helper agents, and a fourth lists strict citation rules.

Those instructions might behave differently on a newer Claude model. The `claude-api` skill, an open-source Agent Skill bundled with Claude Code, accounts for this with prompt-behavior tuning in its `migrate` subcommand:

```text
/claude-api migrate this project to the latest Claude Opus model
```

The migration flags four kinds of prompt that might act differently on the target model: length-control, tool-triggering, subagent, and instruction-following prompts. Ewan's four instructions map onto those four kinds, one each, so the flags show him where to look after the upgrade.